**Q: Can I drop Claude Code's bundled skills for a single session? And can a settings file override that?**

For one session, set the environment variable `CLAUDE_CODE_DISABLE_BUNDLED_SKILLS` to `1`. That turns off the bundled skills, the ones that come with Claude Code, without any edit to settings.json.

A settings file can't undo it. The variable and the `disableBundledSkills` setting work so that whichever one turns bundled skills off, the other can't turn them back on. With the variable at `1`, this setting does not restore them:

```json
{
  "disableBundledSkills": false
}
```

The reverse holds as well: when `disableBundledSkills` is `true`, the environment variable offers no way to bring the bundled skills back for a session.